In a home-renovation chatbot, users attach floor plans to a chat, and the developer expects each attachment to be tied to the conversation it came from. Claude's Files API has no such link. An uploaded file is not scoped to an end user, a conversation, or a session. It is accessible to the entire workspace, so any API key with access to that workspace can access any file uploaded there, whichever chat produced it.

The app therefore has to track ownership itself. It records which `file_id` (the unique ID returned on upload) belongs to which user, treats those IDs as server-side references, and never accepts one from an end user. Files that must stay apart from the rest go in their own workspace and are accessed only with keys scoped to that workspace, since the workspace is the isolation boundary for files.